# How Claude model IDs are built

A Claude model ID is the string that an API request uses to select a model, and each ID identifies a pinned version. For as long as the ID exists, the model underneath it remains constant. The promise applies to model IDs only. The convenience aliases that the Claude API accepts for some earlier models fall outside it.

Two naming schemes are in use on the Claude API, and the Claude 4.6 generation marks the boundary between them.

From the 4.6 generation onward, an ID carries no date:

```text
claude-{name}-{major}[-{minor}]
```

The IDs `claude-sonnet-4-6`, `claude-opus-4-6`, `claude-opus-4-7` and `claude-opus-4-8` all follow this pattern. The square brackets mark the minor segment as optional. A major-version release leaves it out, so Claude Sonnet 5 is `claude-sonnet-5` and Claude Opus 5 is `claude-opus-5`.

Models older than the 4.6 generation end their ID with a snapshot date written as year, month and day:

```text
claude-{name}-{major}-{minor}-{YYYYMMDD}
```

In `claude-haiku-4-5-20251001`, the name is `haiku`, the major version is 4, the minor version is 5, and `20251001` is the snapshot date.

Both schemes produce pinned versions. A reader who sees `claude-opus-4-7` beside `claude-haiku-4-5-20251001` is looking at two IDs with the same stability guarantee, written under different conventions.